Two services share the work in a food-truck ordering bot on Claude Platform on AWS. One greets the customer, the other handles follow-ups, and each signs with its own IAM role. Every follow-up returns a 404 with `thread_not_found`.

The bot uses message threads (beta, header `message-threads-2026-08-12`), which store a conversation so later requests send only new messages. The API can't continue a thread for a different sender. On Claude Platform on AWS, every request must be signed with credentials for the IAM role or IAM user that created the thread, so both services need that identity.

The general rule is to keep the same organization, the same workspace, and the same API key, user or service account for all requests of a thread. A thread created with a workspace key (legacy) stays with that key. These steps rule out sender-related causes, though others such as expiry remain.